For 3-statement models, which link an income statement, balance sheet and cash flow statement, the `audit-xls` skill in the earnings-reviewer plugin of Anthropic's anthropics/financial-services repository lists four bugs to check at model scope. Working capital changes may have the wrong sign, depreciation may not match the PP&E (property, plant and equipment) schedule, the debt maturity schedule may not match principal payments, and dividends may exceed net income without explanation.